A platform administrator oversees several subsidiaries under one parent organization on Claude Platform. She keeps a spreadsheet of credentials and asks teams to tell her when they make a new one, but the sheet is always out of date.

The Compliance API can replace those messages. `GET /v1/compliance/activities` logs an `api_key_created` activity (`APIKeyCreated`) whenever a new API key is created:

```
GET /v1/compliance/activities?activity_types[]=api_key_created
```

Each record has `api_key_id`, the tagged ID of the created key. The optional `scopes` array lists the key's scopes. The optional `restricted_to_organization` boolean says whether the key was restricted to the organization that created it, rather than granted access across the whole parent organization. That field lets her tell narrow keys from wide ones, though it can be missing or null. She should keep paging until `has_more` is `false`.